Rosa, a product counsel, used to compare old memos with new requests by laying them side by side and marking the differences by hand. She wants that comparison done for her, in a form she can audit.

A topic brief, the answer that the Legal plugin's `/brief` skill in Claude Cowork gives to one specific question, has that shape. It is short and organized into three parts: what was decided before, what's different now, and where the two don't line up. It also lists the parts of the prior review that the question affects, which tells Rosa what is being reopened. Every point links to the exact source it came from, so she can open the original and check any statement herself instead of taking the summary on trust.